**Migration guide: moving security automation from an API key to an access token on the Claude Admin API**

This guide is for a Claude Console organization whose tooling configures security settings through the Admin API with an API key.

**Why migrate.** Requests that can change access, weaken protections or move data are *sensitive actions*. By default they must carry an access token with the `org:admin` scope. The token is short-lived, so the harm from a leak is limited.

**Step 1: find the affected calls.** For security and monitoring, search your code for these paths, each under `https://api.anthropic.com/v1/organizations`:

- `POST /ip_allowlist`, which replaces the IP allowlist
- `POST /compliance_settings`, which turns the Compliance API on or off
- `POST /telemetry_destinations`, plus `POST` or `DELETE /telemetry_destinations/{destination_id}`, which add, change or delete an OpenTelemetry destination
- `POST` or `DELETE /telemetry_destinations/{destination_id}/workspaces/{workspace_id}`, which add or remove a workspace on a destination
- `POST /telemetry_destinations/{destination_id}/test`, which tests a destination

**Step 2: supply the token.** Give the job an access token that has `org:admin`.

**Step 3: clear the old key.** Adding a token doesn't displace the key. When both credentials are set, the SDK and the `ant` CLI choose the key, so remove it from the environment that runs the job:

```bash
unset ANTHROPIC_API_KEY
```

**Step 4: watch the responses.** A 403 whose `error.details.error_code` is `api_key_sensitive_actions_disabled` means an API key reached the server. Send the request again with the access token. If you believed that you had already done so, return to step 3 and confirm that `ANTHROPIC_API_KEY` is really unset in that process.